A support lead at a small bicycle-parts distributor wants Claude to answer questions about the company's own product manuals and return procedures, material specific to her business. She needs a worked example of how to give the model that specialized knowledge.

Anthropic's claude-cookbooks repository on GitHub has a guide for this, titled "Retrieval Augmented Generation with Claude." It lives at `capabilities/retrieval_augmented_generation/`. Its subject is enhancing Claude's capabilities with domain-specific knowledge through Retrieval Augmented Generation, abbreviated RAG.

The repository's capabilities overview says the guide demonstrates building a RAG system from scratch, optimizing its performance and creating an evaluation suite. According to that overview, the guide also shows how summary indexing and re-ranking can significantly improve precision, recall and overall accuracy in question-answering tasks. The support lead would start with the folder's main tutorial notebook, `guide.ipynb`.